**Telling Claude how hard to work and how to think**

A long-horizon search agent needs two kinds of guidance beyond its tools: how much work to put into the task and how to reason along the way. The Claude Cookbook harness that reproduces published DeepSearchQA and BrowseComp scores supplies both through Messages API configuration. For the amount of work, it sets `effort` together with `task_budget`. For the manner of thinking, it selects `adaptive` thinking.